**Which page type an analytics call returns in the Python SDK**

Whether an organization analytics method deals with usage or cost determines its page type in the Anthropic Python SDK. Summaries, users, projects, chat projects, connectors, plugins, skills and artifacts under the beta path `client.beta.organization.analytics` all come back as a `SyncPageCursor`. Usage and cost calls differ, even the two whose names lack the word "report": `usage`, `cost`, `usage_report`, `cost_report`, `user_usage_report` and `user_cost_report` return a `SyncReportPageCursor`.

```python
client.beta.organization.analytics.plugins.list(**params)
# SyncPageCursor[BetaAnalyticsPluginActivity]
client.beta.organization.analytics.cost.list(**params)
# SyncReportPageCursor[BetaAnalyticsCostItem]
```